**Q: Zoom Video SDK, Windows. Incoming chat message: where does it arrive, and how do I tell who sent it and to whom?**

It arrives as an `IZoomVideoSDKChatMessage` in the `onChatNewMessageNotify` callback. The Zoom plugin, a partner-built Claude plugin in `anthropics/knowledge-work-plugins`, lists seven methods for it in its Windows API reference. The sender comes from `getSendUser()` and the recipient from `getReceiverUser()`, each an `IZoomVideoSDKUser*`. Two `bool` methods, `isChatToAll()` and `isSelfSend()`, cover whether the message went to everyone and whether you sent it yourself. The text comes from `getContent()` and the identifier from `getMessageID()`, both `const zchar_t*`, while `getTimeStamp()` returns a `time_t`.